**If the agent loop throws halfway, how do I make sure my desktop session still gets cleaned up in TypeScript?**

Wrap the loop in `try` and close the toolset in `finally`. An instance of your `BetaAbstractComputerToolset20260801` subclass (beta), here `desktop`, goes straight into `tools`:

```typescript
try {
  const runner = client.beta.messages.toolRunner({
    model: "claude-opus-5-6",
    max_tokens: 1024,
    tools: [desktop],
    messages: [{ role: "user", content: "Open the text editor and type hello." }]
  });
  for await (const message of runner) {
    console.log(message);
  }
} finally {
  await desktop.close();
}
```

Order matters inside the driver's own override. Await the parent first, so no call is still using the desktop when your `display` wrapper shuts:

```typescript
override async close(): Promise<void> {
  await super.close();
  await this.display.close();
}
```

`client` is a `new Anthropic()` instance, and the tool runner drives the agentic loop for you.